**From agent definition to a place to run code**

The developer of a chemistry flashcard generator has defined an agent but has nowhere for it to execute the Python that draws molecule cards. Claude Managed Agents, a beta using the header `managed-agents-2026-04-01`, supplies this through a cloud environment (the sandbox configuration) and a session (which gets its own fresh Linux container built on that configuration).

Two calls in the Python SDK cover it. The first creates the environment, and the second passes its ID, as a string, along with the ID of the existing `agent`:

```python
environment = client.beta.environments.create(
    name="python-dev",
    config={
        "type": "cloud",
        "networking": {"type": "limited", "allow_package_managers": True},
    },
)

session = client.beta.sessions.create(
    agent=agent.id,
    environment_id=environment.id,
)
```

The `name` should be unique and descriptive so that environments can be told apart later.